Sam administers GitHub for a startup and has a habit of adding every bot to the exceptions list so that automation never gets stuck. Now the team wants a person to review whatever its pull request agent pushes, and Sam is about to add the new bot to the list as usual.

For PR Steward, which acts on github.com as the Claude GitHub App, that exception would undercut the goal. Having GitHub enforce reviews on what PR Steward pushes takes two things. First, require reviews with branch rules. Second, leave the Claude GitHub App out of the exceptions:

* With rulesets, keep the app off the bypass list of each ruleset.
* With a classic branch protection rule, keep the app off the **Allow specified actors to bypass required pull requests** list.

Sam checks every ruleset, since each has a bypass list of its own.